**Which environment type should my setup script create on self-hosted Claude Managed Agents?**

*New here. Our provisioning script was written for the hosted service and creates a cloud environment as step one. I haven't run it against our own server yet. Can I leave that step alone?*

That step needs to change. Cloud environments aren't available on a self-hosted Claude Managed Agents server, and a request to create one returns a `400` error. Have the script create a `self_hosted` environment instead, and then deploy workers for it. Keep a worker polling that environment, because a session on a self-hosted server stalls with no error at the first call that needs a worker if none is there.